Model support for mid-conversation system messages, which are `role: "system"` entries appended partway through a Claude Messages API conversation, spans thirteen model IDs.

- Fable: `claude-fable-5-2`, `claude-fable-5-1`, `claude-fable-5`
- Mythos: `claude-mythos-5-2`, `claude-mythos-5-1`, `claude-mythos-5`
- Opus: `claude-opus-5-6`, `claude-opus-5-5`, `claude-opus-5`, `claude-opus-4-8`
- Sonnet: `claude-sonnet-5-6`, `claude-sonnet-5-5`
- Haiku: `claude-haiku-5-5`

An application on a model without support can migrate to one of these or put its instructions in the top-level `system` field.